The effort comparison loop in the Claude Python SDK calls `client.messages.create` once per effort level, the setting for tokens spent on a response. Only `output_config` changes between calls. Each call is timed with `time.monotonic()`, and the loop prints output tokens, thinking tokens and seconds. Here `client` is `anthropic.Anthropic()` and `prompt` is the request text.

```python
for effort in ("low", "medium", "high", "xhigh", "max"):
    started = time.monotonic()
    response = client.messages.create(
        model="claude-opus-5-6",
        max_tokens=16000,
        output_config={"effort": effort},
        messages=[{"role": "user", "content": prompt}],
    )
    seconds = time.monotonic() - started
    details = response.usage.output_tokens_details
    thinking = details.thinking_tokens if details else 0
    output = response.usage.output_tokens
    print(f"{effort}: {output} output, {thinking} thinking, {seconds:.1f}s")
```